**If I only want to change the encryption key for one region of my Google Cloud project, do I have to resend the settings for every region?**

No. The Claude API beta endpoint Update Google-Managed Project Data Controls changes only what you send, and any controls and regions that you leave out stay as they are:

```
POST /v1/organizations/providers/google/projects/{project_number}/data_controls
```

These data controls are a Google Cloud project's encryption keys and storage buckets for Claude on Google Cloud's Agent Platform. With this endpoint you can turn a control on or off, or change the key or bucket set for a region. A request that names a single region leaves the other regions untouched.